**How to share a private MCP server with your team in Claude Code**

Suppose you added the hosted Claude Code documentation server, an MCP (Model Context Protocol) server with full-text search over the docs, under the name `claude-code-docs`. It has worked well, and your teammates want it too. A server's scope determines who can use it, and that scope is fixed at the moment the server is added. Moving it therefore takes a removal followed by a new add.

**1. Find the current scope.**

```bash
claude mcp get claude-code-docs
```

The output shows which scope holds the definition. A server added without a `--scope` flag is at `local` scope, private to you in this project.

**2. Remove the existing entry.**

```bash
claude mcp remove claude-code-docs --scope local
```

Removing first leaves the server with a single definition once you re-add it. Skip this command if the local entry is already gone.

**3. Add it again at project scope.**

```bash
claude mcp add --scope project --transport http claude-code-docs https://code.claude.com/docs/mcp
```

Claude Code writes the entry to `.mcp.json` in the project root.

**4. Commit `.mcp.json`.** Version control is how the definition reaches other people.

**5. Tell teammates to expect a prompt.** After cloning the repository and starting Claude Code, each person is asked to approve the server. It connects for them once they do.

Running `claude mcp get claude-code-docs` again confirms the scope that now contains the definition.